`GET /v1/sessions/{id}/events` lists the events of a Claude Managed Agents session but never includes `event_start` or `event_delta`. Those two are live-preview events, sent on a stream while the model generates, and the stream is the only place where they exist. Their names are unusual as well: other event types follow the `{domain}.{action}` convention, as `session.status_idle` and `agent.tool_use` do, and this pair is the one exception.